In Anthropic's financial services guide to building autonomous AI agents, Phase 3 of the implementation roadmap is "Scale across the enterprise." The guide recommends deploying agent networks at this stage to enable complex workflows like automated compliance checks and continuous portfolio rebalancing. It pairs this with proper governance, which means aligning with model risk guidelines like SR 11-7, documenting everything and making decisions auditable.